If the goal is to take away someone's access to a shared classic Claude project on a Team or Enterprise plan, the person has to be removed in the project's sharing settings. Putting the project away won't do it, because the member list, each permission level and the project knowledge are all kept and come back unchanged when the project is brought back. That is how archiving and unarchiving work, and the removal can be done before archiving or afterward.